**Reviewing or stopping a scheduled Slack recap**

After you ask @Claude to post a summary every weekday at 9am, you may later want to see what is scheduled or bring the recap to an end. Both are possible: scheduled items can be listed, and they can be canceled. In Claude Tag, a daily recap and other scheduled work of this kind are managed as standing work.